**Can Claude actually make real files, or do I still have to paste its text into Word and Excel myself?**

You don't have to paste anything. Claude's file creation feature lets it create and edit spreadsheets, documents, presentations and PDFs directly, then return them to you for further edits. The point is to remove manual busywork such as wrestling with spreadsheets, formatting documents and building decks, so that more of your time goes to spotting opportunities and shaping the narrative. It also brings Claude's analysis straight into the files themselves.

If you use a Team or Enterprise plan, read Anthropic's guidance titled "Configuring network access," which gives additional information about code execution and file creation security.